**Connected tools compared in the inventory-planner skill**

The inventory-planner skill in Anthropic's small-business plugin changes what Claude offers or hands off according to which tools the owner has connected.

| Situation | What the skill tells Claude to do |
|---|---|
| Google Calendar is connected | Offer a recurring block for the restock decision, because restocking goes better as a rhythm than as a fire drill |
| QuickBooks or NetSuite is connected | Give the `ap-processor` skill a coded memo for each purchase order (PO) |
| The owner wants a tool that isn't connected or listed | Offer the `build-connector` skill |

The memo carries the vendor, PO number, total and expected date, plus the account, class and job. Its purpose is to let the bill three-way-match against a real record on arrival. Ownership does not move: inventory-planner keeps the approved PO document, while `ap-processor` only reads POs and never creates them.

The named connectors are described as "the tested paths, not a wall." For anything else, `build-connector` checks the connector directory first and otherwise connects through Zapier. It never hand-builds against a raw API. After the connection exists, the new tool behaves like any other optional connector and falls under the same approval gates.

Of the skill's five reference files, `reference/data_sources.md` is the one about inputs: Shopify, Square, NetSuite and the CSV path, with required fields. PO structure and vendor emails are in `reference/po_drafting.md`. The remaining three are `reference/velocity_and_reorder.md` (7/28-day math, distortion handling, reorder sizing), `reference/seasonality.md` (when to adjust and when to ask) and `reference/gotchas.md` (mistakes that stock out a bestseller or bury cash in a pallet).